The `subscription_renewed` activity type records, in the Claude Compliance API feed at `GET /v1/compliance/activities`, that a subscription was renewed. Two optional fields describe the renewal, and each is a string or null. `billing_interval` gives the billing interval, for example monthly or annual. `plan_type` gives the plan type being renewed into, for example team. The response object is named `SubscriptionRenewed`.